When a Claude workspace stops using the bucket in your own cloud account, more changes than where its data lands. The workspace also exits Enterprise Frontier Safeguards, the beta program under which Anthropic doesn't retain prompts and responses. Storage that the customer owns is a requirement of that program, so a workspace cannot stay in it without such storage.